A constructor argument is the top-ranked credential source in the Anthropic SDK for the Claude API. An API key, access token or credentials passed this way always override every environment variable and every configuration profile (a named settings file). Without such an argument, the SDK tries four more sources in order: `ANTHROPIC_API_KEY` or `ANTHROPIC_AUTH_TOKEN`, then the profile named by `ANTHROPIC_PROFILE`, then the Workload Identity Federation environment variables, and last the active profile. Resolution ends at the first source that yields a credential.